**A teammate says we can't start round 1 of our hill-climb yet because our eval has "a generation step in the middle." What does that mean, and why does it block us?**

Hill-climbing means editing your Claude-powered app, re-running a fixed eval and repeating. Usually the thing you edit directly shapes the output that gets graded. In some flows it doesn't. The prompt you tune first builds an artifact, such as a synthesized corpus, a retrieval index or a memory store, and the eval then scores reads against that artifact. The building step is stochastic, so an identical prompt can yield a different artifact each time. Your teammate wants that build variance measured before round 1, so that later score changes can be judged against it.